Rhizome AI is a plugin listed in the Claude Marketplace on claude.com, at https://claude.com/marketplace/plugins/rhizome-ai, and it can be added to Claude from that page. Its listing says the plugin will "Answer any FDA, EMA, or other HA question with exact, page-level citations and exhaustive research", where HA stands for health authority. That description is the listing's own claim about the product.